**Adobe Journey Optimizer in the Claude Marketplace**

The Claude marketplace on claude.com carries a plugin for Adobe Journey Optimizer, abbreviated AJO. Its listing opens with the line "Understand and troubleshoot your Journeys and Campaigns" and offers an "Add to Claude" link. The plugin lets a user inspect, summarize and troubleshoot four kinds of AJO objects directly from Claude: journeys, campaigns, offers and channel configurations.

The listing explains the plugin's approach in terms of AJO's retrieve APIs, the programming interfaces that return information from the product. According to the listing, the plugin turns those APIs into plain-language answers. It names two chores that this removes: parsing JSON, and jumping across product screens.

Four uses are spelled out in the listing. A user can check the statuses of journeys and campaigns. A user can also surface drafts that are stopped or orphaned. Spotting issues in channel configurations is the third use, and reviewing the orchestration portfolio is the fourth. The first and third match object types that the plugin covers by name, since statuses concern journeys and campaigns, while configuration issues concern channel configurations.

One condition accompanies these claims. The plugin's tools are served by the AJO MCP server, and the listing states, "The AJO MCP server is in beta." The described abilities to check statuses, surface drafts, spot channel problems and review the portfolio therefore rest on a server that carries a beta label.